**Q: Where's the export in Claude Desktop? Claude for Government, moving machines.**

It lives in Settings on the old computer, if your organization allows the move feature. The steps are:

1. Open the account menu and select **Settings**.
2. Go to the **Import and export** page.
3. Select **Export**, and select **Export** a second time in the dialog that opens.
4. Choose where the zip file should be saved.

Read the final screen before closing it, because that is where Claude Desktop lists anything the export skipped. The resulting zip file isn't encrypted, so save it somewhere private. For the move to work, both computers need an up-to-date Claude Desktop and the same operating system.